Hovering over the delete button in CloudFormation, a developer at a travel journal app hesitates. She wants to end Anthropic's access to an Amazon S3 bucket, but she fears losing the bucket too, and she isn't sure which stack is the right one.

The bucket was customer-owned storage for Enterprise Frontier Safeguards (EFS, in beta) on Claude Platform. Its stack name appears in her deploy command: `anthropic-storage-<RoleDigest>`, or `anthropic-storage-<organization ID>` if the setup has fixed role names. Deleting that stack removes Anthropic's access and leaves the bucket and its key intact. She should do it only after the storage destination's delete finishes or her Anthropic account team tells her to.

She can't undo it by herself. Redeploying the template won't give Anthropic access again, so if she ever wants a workspace to use this bucket later, she contacts her Anthropic account team before selecting it.